`plugin_installation_setting_deleted` objects have no `id`. The Claude Enterprise Plugins API returns one after successfully removing an installation setting from an organization-owned plugin, and identifies it by the pair `plugin_id` and `target`. For the organization-wide setting, `target` is `{"type": "organization"}`; a group removal looks like the example below. The Activity Feed records the removal, while the plugin's `updated_at` stays the same.

```json
{
  "type": "plugin_installation_setting_deleted",
  "plugin_id": "plugin_01Hq3vX8kZcN2mB7pR4tY9wL",
  "target": { "type": "rbac_group", "rbac_group_id": "rbac_group_01F3xQqQzXyWvUtSrQpOnMlK" }
}
```